Installing a plugin from the plugins dialog of the Claude Code VS Code extension brings up a form for its required configuration options that lack both a value and a default. To set or edit any option, go to the plugin's row. Click the gear icon there, or, if the row shows a three-dot **More actions** button in its place, open that menu. Either way, the control is called **Configure options**.